A video-editing agent starts slow render jobs, tells Claude each is still in progress, and reports the outcome later. One day an API error hits, and Claude never learns that a render finished.

The agent uses async tools with the SDK thread helper for message threads, the beta Claude API feature that stores a conversation server-side. Two behaviors matter here.

First, a replay (the full conversation sent in a new create request) resends two kinds of block just as the developer sent them: a `tool_result` block with `status: "running"`, and a later block for such a call.

Second, a call to the helper can fail before any response starts, as with that API error. The helper then drops the messages given to that call. This explains the lost update. Her code should hold on to those messages and send them again after such a failure.